**Q: I remember an older trick for getting Claude to write past the output length cap. What was it?**

A: You're probably thinking of a Claude Cookbook tutorial from May 2024, "Sampling responses from Claude beyond the max tokens limit", written by Anthropic and filed under Responses. It generated responses longer than the `max_tokens` limit, the Claude API parameter that caps the length of a response. The method was a prefill technique with message continuation. Prefill means supplying the beginning of Claude's reply yourself, and continuation means having Claude carry on from that text, so that the full output extends past what a single response allowed. Keep the date in mind when you read it, since the tutorial reflects May 2024.